**How to begin handing work to Claude for Teachers**

These steps are for a US K-12 teacher with a verified educator account in Claude for Teachers, Anthropic's free offering for educators and districts.

1. **Know the training default.** Model training is off by default on every verified educator account. Anthropic's wording for this is "Your data doesn't train our models."

2. **Learn which tasks suit AI.** Anthropic offers AI fluency resources for pK-12 teachers. They include AI Fluency courses co-created with Teach For America and a train-the-trainer module co-created with the American Federation of Teachers. Anthropic describes the material as model-agnostic and practical. It addresses which classroom tasks AI is suited for and how to use AI responsibly with students in mind.

3. **Ask for a draft.** Request a lesson or a quiz. Anthropic says that Claude produces the draft in minutes.

4. **Review before using it.** In Anthropic's description, the draft is followed by the teacher's own work. Read it, adjust it and decide what is right for your class. The stated aim is to give you back time to teach.

5. **Schedule the repetitive jobs.** Claude Cowork is the tool that Anthropic presents to teachers for cutting down repeated work. Choose a recurring task, such as newsletters, lesson folders or resource lists. Set it up one time, and Claude handles it on a schedule from then on.

Steps 3 and 4 apply to a single request that you make and then check, while step 5 applies to a task that recurs after one setup.